Lawyers who handle several clients or engagements need the context of each one held apart from the rest, and a substantive skill doing legal work sometimes has to know which matter it is operating in. Anthropic's claude-for-legal repository on GitHub covers both needs in its regulatory-legal plugin with matter workspaces, each of which isolates a single client or engagement. The skill that manages these workspaces is called `matter-workspace`.